`IMeetingAudioController` and `IMeetingCameraHelper` are two interfaces in the Zoom Windows Meeting SDK's tree of singletons, both found under `IMeetingService`. The first is the place to mute audio and is one step below the meeting service. The second controls a remote camera and is two steps below it, behind `IMeetingVideoController`. The Zoom plugin's singleton hierarchy guide, in Anthropic's knowledge-work-plugins repository, gives these paths:

```
IMeetingService → IMeetingAudioController
IMeetingService → IMeetingVideoController → IMeetingCameraHelper
```